An engineer building a file-handling agent in Python shows users a maximum file size in the settings screen. To avoid hard-coding the number, she imports a constant from the agent toolset module of the `anthropic` package. She bumps the package from `0.x` to version 1, and that one import line breaks.

In version 1 of the Anthropic Python SDK, `anthropic.lib.tools.agent_toolset.READ_MAX_BYTES` is one of the deprecated exports that were removed. The name to use now is `anthropic.lib.tools.agent_toolset.DEFAULT_MAX_FILE_BYTES`. The module path is the same, so she updates the imported name and each place that refers to it:

```python
# Before (0.x)
from anthropic.lib.tools.agent_toolset import READ_MAX_BYTES

# After (v1)
from anthropic.lib.tools.agent_toolset import DEFAULT_MAX_FILE_BYTES
```

A project-wide search for `READ_MAX_BYTES` finds any remaining references.